**Q: First plugin for Claude Code here! How am I supposed to name my commands, agents and skills, and how does a command get its slash name?**

All three use kebab-case, which means lowercase words joined by hyphens. The plugin-structure skill in Anthropic's plugin-dev plugin sets out the conventions. Commands are `.md` files, and the file name becomes the slash command: `code-review.md` gives `/code-review`, and `run-tests.md` gives `/run-tests`. Agents are also `.md` files, named to describe their role, such as `test-generator.md` or `performance-analyzer.md`. Skills differ because the convention applies to a directory name instead of a file name, for example `api-testing/` or `database-migrations/`.